Reviewing a customer support backend, Lena finds a global lock around every Ruby call to Claude. A comment explains that the original author feared trouble when several threads touched the library's enums, or when a second request started before the first had finished.

The Anthropic Ruby SDK (anthropic-sdk-ruby) dealt with both worries in version 0.1.0-alpha.1, released on 2025-04-08. That alpha release made enum classes, the SDK's fixed sets of named values, thread safe. It also added support for overlapping HTTP requests in the same Fiber, Ruby's lightweight unit of cooperative concurrency.

Lena can conclude that the two reasons in the comment were addressed in that release. Those changes cover enum classes and same-Fiber requests specifically, so she still checks whether the lock protects any of her team's own shared state before removing it.